# How the Edit tool in Claude Code decides whether to apply a change

Claude Code's Edit tool works by exact string replacement. Each call carries an `old_string` and a `new_string`, and the tool swaps the first for the second. One refusal comes ahead of everything else: a path that matches a `Read` deny rule is rejected, and that includes creating a new file at that path. After that, three checks must pass.

**Read-before-edit.** Claude must have read the file during the current conversation. A read that was cut short with a `PARTIAL view` notice does not count. Claude Opus 4.6, Claude Haiku 4.5, and older models need the read every time. Newer models may edit a file they haven't read, provided that reading it would not trigger a permission prompt and the Read tool is available.

**Match.** The text in `old_string` has to be present in the file exactly as written. One character of difference in whitespace or indentation makes the match fail.

**Uniqueness.** The text has to occur exactly once. With several occurrences, Claude either extends `old_string` with enough surrounding context to identify a single one, or sets `replace_all: true` to change all of them.

A file may change on disk between Claude's last read and the edit. The edit still goes through if `old_string` matches the current content exactly and unambiguously and Claude Code can read the file without prompting. The result then notes that the file carries other changes, so Claude re-reads it before any edit that depends on surrounding content. In every other case, such as a stale `old_string` or multiple matches without `replace_all`, Claude reads the file again first.